**Using the Python SDK, how can I check which tagging categories our owners have set up in Claude Enterprise, and what order do they arrive in?**

List the project tag keys, which are the categories (such as `cost_code`) behind the beta project tags feature. Put your Enterprise Admin API key in the `ANTHROPIC_API_KEY` environment variable, and use the latest SDK, which sends the beta header for you:

```python
import anthropic

client = anthropic.Anthropic()

for tag_key in client.beta.organization.apps.project_tag_keys.list():
    print(f"{tag_key.key}: {tag_key.id}")
```

The request returns your organization's active tag keys, with the newest first. A single response holds up to 20 tag keys unless you ask for more. The key needs the `read:project_tags` scope.